Newest Bundles come first when an organization lists them through the beta Claude Tag API, which only Claude Enterprise organizations can use. Each Bundle, a named set of access that Claude uses in Slack, appears as an object whose `type` is `"bundle"`. Its other fields are `id`, `display_name`, `description`, `instructions`, `created_at` and `updated_at`. Because the response is a paginated list, these objects sit in an array called `data`, next to a field called `next_page`.